Claude Design, Claude Slides and Claude Docs are beta features, and none of them is covered under Anthropic's Business Associate Agreement (BAA). The exclusion holds in a Claude Enterprise organization whose Primary Owner has activated HIPAA compliance and accepted the BAA, because the agreement excludes these three betas.